Priya maintains a shared metrics backend and wants one chart of Claude Code usage split by operating system, with Windows Subsystem for Linux (WSL) users shown apart from everyone else. She was about to ask developers to tag their machines by hand.

Claude Code already labels its OpenTelemetry metrics and events with resource attributes, which describe where the data came from. `os.type` holds values such as `linux`, `darwin` or `windows`, `os.version` holds the version string, and `host.arch` holds the architecture, such as `amd64` or `arm64`. `wsl.version` appears only when Claude Code runs on WSL. Each export also carries `service.name` and `service.version`, and the meter name is `com.anthropic.claude_code`.

Two attributes are off by default: `host.name` and `host.id`, the machine's name and ID. Priya's chart needs neither, since grouping by `os.type` and checking for `wsl.version` covers it.